PENDING is the fallback recommendation in the Prior Authorization Decision Rubric, the `rubric.md` file of the Prior Authorization Review Skill in Anthropic's anthropics/healthcare GitHub repository. The decision table for Lenient Mode, the rubric's default policy, assigns PENDING to unclear or uncertain cases and describes it as the "Default safe choice when can't determine". The step for evaluating medical necessity criteria repeats the point, sending unclear cases to PENDING as the "safe default".